**So I assume I have to sit at my computer the whole time a redesigned Claude Code project is running, or else it stops?**

No. Anthropic says that in the redesigned Claude Code projects, released in beta on September 17, 2026, the work keeps going after you step away. You can also steer the project from your phone, which means you can give direction without being at your desk. The work in question is what Claude manages after you describe the task: scoping the request, running parallel threads, reviewing their output, and assembling the result.